Ticks that sit on the lines, labels that don't collide and true size on paper are the reasons to script a math figure in Python instead of hand-writing HTML. True size comes from measuring in inches: `figsize` in matplotlib, or 96 px per inch in SVG. Where the sandbox has matplotlib, one figure object saves to either format:

```python
fig.savefig("figure.svg")
fig.savefig("figure.png")
```

Where it doesn't, the standard library writes plain SVG. Repeated figures reuse the first drawing. Claude takes this approach from the `k12-lesson-differentiation` skill in Anthropic's k12-teacher-skills repository.